`exp` stays in force for an agent identity token even after the agent stops sending tokens. In self-hosted Claude Managed Agents, you end an agent's tokens by removing the MCP server entry from the agent or by archiving the agent. Neither step cancels a signed JWT that has already gone out. Such a token remains valid until its `exp`, which is at most 5 minutes by default, and whoever holds it during that time can act as the agent at the token's audience.